**Choosing which tool results supply fetchable URLs**

Between 1 and 128 uniquely named entries can specify which server tools' results (those of `web_search` and `web_fetch`) provide URLs that a Managed Agents agent on Amazon Bedrock may fetch. In the Anthropic Terraform provider's `anthropic_beta_bedrock_agent` resource, that list is `only.tools` under `web_fetch.url_sources.server_tool_results`. Leaving it empty does not work as a way to exclude every tool, because the empty list is rejected. A configuration that wants no tool's results to count uses `none`, as below.

```terraform
url_sources = {
  server_tool_results = { none = {} }
}
```